Automatic approval in Claude in Chrome lets Claude approve actions it determines to be safe, using the same mechanism as auto mode in Claude Code. A classifier reviews each action Claude is about to take, such as navigating to a new website or entering text into a page, and checks it against the user's original request. An action that does not match the request is blocked. Users who would rather keep approving actions manually can switch the feature off in their settings.